**Debugging a week-long coding session on the Claude Messages API. The stored messages contain three `compaction` blocks. Which one tells me what the model is actually working from?**

The last one. Threshold compaction (beta `compact-2026-01-12`) summarizes older context when input tokens reach the trigger, and a long-running conversation can go through that several times. The final `compaction` block reflects the final state of the prompt: its summary replaces the content that came before it, including the two earlier summaries. To see what the model has, read that last summary plus everything after it. One exception applies: a block whose `content` is `null` holds no summary, so the API ignores it and nothing was compacted at that point.